**Our engineers keep adding plugins to the repo we sync into Claude, and I'm tired of setting each one's visibility by hand. Can I set it once?**

You can. On a Team or Enterprise plan, open **Marketplaces** in **Organization settings**, select the marketplace, and set **Default access** on its page. That value becomes the availability for every plugin from the marketplace that has no setting of its own, and it also covers plugins added to the marketplace later. Availability is what decides whether members can see, install, or must keep a plugin. A plugin you've already configured individually keeps its own setting.

Anthropic's directory is more limited: its marketplace-level **Default access** offers only **Not available** and **Available to install**.